A table with a toggle for sort direction needs care when it is backed by a sortable list endpoint of Claude Managed Agents (beta). If the user flips the direction on page three and the app resends the cursor it was holding, the API answers with 400, because cursors remember the sort direction they were created under. Dropping the old cursor and starting a fresh request avoids this. Switching a filter or the `limit` while keeping the cursor is permitted. The setting that cursors lock in is the `order` query parameter, set to `asc` or `desc`.